Offboarding an engineer from a Claude Platform workspace can leave some Claude API traffic running on keys the engineer used or made. One group of keys carries on because the keys are legacy ones with no owner. Another carries on because losing the creator does not disable the key; what ends its use in a workspace, after a short delay, is removing the associated service account from that workspace. The ownerless ones are workspace keys, and the others are service account keys.